**Q: I always assumed "research preview" in Claude meant the nearly finished version that comes after beta. Is that right?**

You have the order reversed. A Claude feature labeled research preview is earlier in development than one labeled beta. The label means Anthropic is giving you a first look at something it is still exploring, so the feature is more likely to change significantly before it becomes generally available. Beta is the label for features that are further along and stable enough for regular use. If you try a research preview feature, expect that it could look or work quite differently later, and keep in mind that not every research preview or beta feature ends up as a permanent part of Claude.